**Q: Capacity planning question. With three agents on a Claude Managed Agents roster, are only three workers ever running?**

More can run than you list. The roster, `subagents.predefined_agents` in a `multiagent_20261001` block (beta), names which agents the coordinator may delegate to, and its limit of 20 counts unique agents. Running instances aren't what it measures. The coordinator may spawn several copies of each listed agent, so one `reader` entry can become six readers working on six sources, each in its own thread.

For planning, watch a separate limit: a session allows at most 25 child threads, idle ones included. If a long session needs more, archive the finished threads.